# Self-test: four ways a Claude Code skill or command fails to run

Read each scenario, decide on the cause, then check the answer.

**1.** You type `/deploy-notes` and Claude Code replies `Unknown command: /deploy-notes` with nothing after it. Does the lack of a suggestion make this a different error?

*Answer:* No. `Unknown command: /<name>` means the command isn't recognized, and it appears with or without a `Did you mean` suggestion.

**2.** A colleague sees `Workflow "<name>" is disabled via disableBundledSkills` and says the setting should only affect skills. Are they right?

*Answer:* No. The `disableBundledSkills` setting can disable workflows as well as skills. The skill version of the message is `Skill "<name>" is disabled via disableBundledSkills`.

**3.** A skill of 5,000 characters is given an argument of 4,000,000 characters, which is filled into it. What happens?

*Answer:* The total is over the limit. Claude Code allows 4,000,000 characters for a skill, command or hook together with the arguments filled into it, and reports `This skill, command or hook and the arguments filled into it add up to more than 4,000,000 characters`.

**4.** A command is spelled correctly but Claude Code says it is unavailable. Which three conditions, each with its own message, can cause this?

*Answer:* The account (`/<name> needs a Claude subscription`), the provider (`/<name> isn't available with <provider>`), and an environment variable (`/<name> isn't available while <VARIABLE> is set`). The last two name the provider or variable responsible, which tells you what to examine.